Claude Tag is proactive in Slack: Anthropic says @Claude doesn't wait to be asked. It can surface a thread that went quiet and post when a deploy is live. When a decision needs a particular person's call, @Claude can flag it and tag that person back, so mentions run in both directions between Claude and the team.